An online retailer runs its inventory tools behind a Claude Enterprise MCP tunnel installed with Helm. Setup added a new certificate authority (CA) after the stored one was lost, and the on-call engineer wants pods restarted only if the certificates agree.

These commands, using OpenSSL 3, read `ca.crt` and `tls.crt` from the `mcp-tunnel` Secret and verify that the CA signed the server certificate:

```bash
kubectl -n mcp-tunnel get secret mcp-tunnel -o jsonpath='{.data.ca\.crt}' | base64 -d > ca.crt
kubectl -n mcp-tunnel get secret mcp-tunnel -o jsonpath='{.data.tls\.crt}' | base64 -d |
  openssl verify -no-CApath -no-CAstore -CAfile ca.crt &&
  kubectl -n mcp-tunnel rollout restart deployment/mcp-tunnel &&
  kubectl -n mcp-tunnel rollout status deployment/mcp-tunnel
```

The `&&` chain restarts the deployment only after the check passes. Without `OK`, revoke nothing. An install with another name uses that name in place of `mcp-tunnel`. Research preview tunnels in claude.ai need release 3.0.0 or later.